**I'm fairly new to this. In my Electron app using the Zoom Meeting SDK, I trigger an action and my handler never fires, and a few features only half work. Where should I start looking?**

Start with the order of your calls. The Zoom plugin for Claude has a troubleshooting guide that groups these symptoms as "callback silence or partial feature behavior", and it says to make sure controller callbacks are registered before you invoke actions. Next, look at initialization: the guide warns against initializing the same singleton, an object meant to exist only once, in multiple processes. Finally, check whether the feature is available to you at all. The guide advises confirming availability for both your account type and your meeting type.